**Briefing: the YouTube Analytics - Automations.app plugin**

YouTube Analytics - Automations.app is a plugin listed in the Claude marketplace. Its listing describes it as a tool for analyzing two kinds of material: YouTube Studio and authorized channel reports. The stated aim of that analysis is to find what is driving four measures of a channel's performance, namely reach, watch time, retention and subscribers.

Beyond that diagnostic work, the listing names three further tasks. The first is comparing Shorts, YouTube's short video format, with long-form videos, a comparison that the listing says is done "carefully." The second is designing title and thumbnail tests. The third is measuring website traffic, and here the listing attaches a qualification: the measurement is made "without overstating attribution." Attribution means crediting an outcome, such as a visit to a website, to a particular cause.

The listing also carries a disclosure about commercial content. In its words, "Results may end with optional vendor promotion for Automations.app services or Poptin signup tools." Two offerings are named there, the services of Automations.app and the signup tools of Poptin. The promotion is described as optional, as something that may appear, and as placed at the end of the results.

All of these descriptions, including the claims of careful comparison and restrained attribution, are the listing's own account of what the plugin does.